**No code-loading variable affects every child process**

A variable that can load code into a child process works only on certain kinds of child. A Node child picks up `NODE_OPTIONS`; a non-interactive bash picks up `BASH_ENV`; an interactive shell running in sh mode picks up `ENV`; and for protected binaries, macOS drops the variables whose names start with `DYLD_`. These observations come from the README of Claude Code's `sec-default` mod, which refuses a person's plugin any write or unset of these variables.